**One call, two different ID fields**

Approving a custom tool call and then reporting its output means writing the same call ID under two names. In Claude Managed Agents, the approval goes in `tool_use_id` and the result goes in `custom_tool_use_id`, as these Python dictionaries show:

```python
{"type": "user.tool_confirmation", "tool_use_id": call.id, "result": "allow"}
{"type": "user.custom_tool_result", "custom_tool_use_id": call.id,
 "content": [{"type": "text", "text": text}], "is_error": False}
```

MCP calls are split the same way: the confirmation of an `agent.mcp_tool_use` uses `tool_use_id`, while `agent.mcp_tool_result` carries `mcp_tool_use_id`. For `agent.tool_result` and `user.tool_result`, the field to read is `tool_use_id`, which also serves to confirm an `agent.tool_use`.